**Worked Example: Assembling a Rollout Plan for Claude Cowork**

Priya leads the rollout team at a company that will run Claude Cowork on a third-party platform. Its designers use Macs and its finance staff use Windows computers. She starts on Claude Academy at "Set up and govern Cowork," the page that brings together what a team like hers needs to set up, govern, and roll out Cowork.

**Deployment.** With two operating systems in the company, Priya needs two Help Center articles. She assigns "Deploy Claude for Mac" to the technician who supports the designers and "Deploy Claude for Windows" to the one who supports finance.

**Platform reading.** Cowork on third-party platforms has a dedicated guide, titled "Cowork on third-party platforms," so it goes on her list. She also adds the separate "Claude Cowork Security Overview (Third-party platforms)."

**Administrator references.** For the administrators, she adds two guides: the "Cowork monitoring reference" and "Claude Cowork Desktop Security Architecture."

**Enablement.** Priya then designs an enablement program, which is a plan that sequences training, office hours, and self-serve resources for each cohort of users. She treats design and finance as two cohorts and writes out the order of those three elements for each.

Her finished plan contains two deployment articles, two third-party platform guides, two administrator references, and one enablement sequence per cohort.